An evaluation of an MCP server should contain some questions that put the LLM at risk of making mistakes or misinterpreting what is asked. Authors achieve this by making a question ambiguous or by making the choice of tools to call a difficult decision. However ambiguous it is, the question has to keep exactly one verifiable answer. This recommendation is the guideline "Include ambiguous questions" in the MCP Server Evaluation Guide, from the mcp-builder skill in Anthropic's anthropics/skills repository.